**Git access returning to a container you distrust**

An agent pushed to branches it shouldn't have touched, so you paused it on your self-hosted Claude Managed Agents server, and one of its containers is still up. Lifting the pause now could give that container its Git and gateway access back. Also, the next message to the session can cause an interrupted call to execute a second time in a sandbox with the same `/workspace` files. The pre-unpause step for the first problem is to stop each sandbox that you suspect.